Move to Claude is one of two ways to keep a project from the standalone Claude Design site at claude.ai/design, which closes on December 14, 2026. The project's owner selects it inside that project. The other way is for the owner to download the project as a ZIP holding the project's files. Anthropic's December 1, 2026 changelog entry notes that neither route includes chats or comments.